Aisha is writing a reminder tool for her nonprofit's onboarding. It needs the dates attached to a volunteer coordinator's invitation, and her first attempt assumed they would arrive as numbers.

The Claude API's Get Invite endpoint, `GET /v1/organizations/invites/{invite_id}` in the beta organization API, shows three time fields in its example response, and all three are timestamp strings:

```json
{
  "accepted_at": "2019-12-27T18:11:19.117Z",
  "expires_at": "2024-11-20T23:58:27.427722Z",
  "invited_at": "2024-10-30T23:58:27.427722Z"
}
```

Aisha should parse `invited_at`, `expires_at` and `accepted_at` as text holding a date and a time. The example values differ in precision: `accepted_at` has three digits after the seconds, while `invited_at` and `expires_at` have six, so her parser should accept both lengths.